**Edits showed up in the main folder**

Halfway through a task, Dmitri ran `/background` in Claude Code, and the changes kept landing in his own checkout. He had expected a separate copy.

Background sessions usually move into an isolated git worktree under `.claude/worktrees/` before editing, but Claude skips that step in five cases:

- An already open session was moved to the background with `←` or `/background`. It keeps editing where it was working, which is Dmitri's case.
- The session is already inside a linked git worktree.
- The file being edited is inside a linked git worktree, such as one the session or its subagent created with `git worktree add`.
- The working directory isn't a git repository and no `WorktreeCreate` hook is configured.
- The write is outside the working directory.

For an isolated session, Dmitri can start a new one with `claude --bg` in his repository.